# Worked example: reading a marketplace validation report

A Claude Enterprise administrator checks a branch of a plugin marketplace with the Plugins API and the Python SDK. The call needs an Enterprise Admin API key and is unavailable to Claude Console organizations or those with HIPAA readiness enabled.

```python
import anthropic

client = anthropic.Anthropic()

report = client.organization.plugin_marketplaces.validate_repository(
    repository_url="https://github.com/example-org/claude-plugins",
    ref="release-candidate",
)
```

The required `repository_url` is the `https://` address of a public github.com repository. The optional `ref` could also be a full 40-character commit SHA; without it, the branch a synchronization would read is used, usually the default branch. The request succeeds and returns:

```json
{
  "type": "plugin_marketplace_validation_report",
  "valid": false,
  "ref": "release-candidate",
  "commit_sha": "9fceb02d0ae598e95dc970b74767f19372d61af8",
  "total_plugin_count": 3,
  "manifest_error": null,
  "manifest_error_code": null,
  "plugin_errors": [
    {
      "name": "deploy-helper",
      "error": "The plugin has a top-level bin/ directory.",
      "error_code": "marketplace_sync_bin_directory_not_allowed"
    }
  ],
  "plugin_warnings": [
    {
      "name": "release-notes",
      "warnings": [
        {
          "message": "plugin.json has unrecognized top-level keys: owners",
          "error_code": "marketplace_sync_plugin_unrecognized_keys"
        }
      ]
    }
  ]
}
```

A synchronization would skip `deploy-helper`, so it appears in `plugin_errors` and makes `valid` false. The warning on `release-notes` would not have done so. A `true` result requires a well-formed `marketplace.json` and an empty `plugin_errors`.

Both manifest fields are `null` here. They are filled when nothing could be validated: the source was unreadable, or `marketplace.json` was missing, malformed, or over a limit. Such a case still arrives as a report, with no HTTP error. `total_plugin_count` shows that the manifest declares three plugins; an unreadable manifest gives `0`.

`ref` echoes the branch name. It is `null` for a commit SHA, for an archive upload, or when no branch was named and the default branch was read. `commit_sha` identifies the validated commit. For an archive downloaded from a Git host, sent to `validate_archive`, that value comes unverified from the ZIP comment field, if the host recorded one.